Daniel manages laptops for a game studio. He wants the studio's centrally defined settings to take effect once an employee signs in to Claude Code. Several build engineers also work with API keys and tokens, and he does not want to shut them out.

The managed setting that fits is `allowedAdminConsoleOrgUUIDs`, which Claude Code 2.1.336 added on December 3, 2026. It applies the settings of an organization in Anthropic's Enterprise Admin Console after sign-in, and it still allows API keys and tokens.

That last point separates it from `forceLoginOrgUUID`, which does not leave API keys and tokens allowed. Since Daniel needs both the console's settings after sign-in and working keys for his build engineers, he puts `allowedAdminConsoleOrgUUIDs` in the studio's managed settings instead of relying on `forceLoginOrgUUID`.